The backend of a crossword-clue generator has grown a tangle of nested `if` statements for odd replies from Claude. It also just began requesting clues in a fixed schema.

A single Python dispatcher on `stop_reason`, the Claude Messages API field that says why generation stopped, is tidier. The `handle_` functions are your own:

```python
def handle_response(response):
    match response.stop_reason:
        case "tool_use":
            return handle_tool_use(response)
        case "max_tokens":
            return handle_truncation(response)
        case "model_context_window_exceeded":
            return handle_context_limit(response)
        case "pause_turn":
            return handle_pause(response)
        case "refusal":
            return handle_refusal(response)
        case _:
            return next(
                (block.text for block in response.content if block.type == "text"),
                "",
            )
```

`case _:` covers `end_turn` and treats any other value as a complete response. An app using structured outputs or strict tools should therefore add a `schema_enforcement_failed` case that discards the response without running its tool calls. Models later than Claude 5.5 can return that value on a rare schema mismatch.